**Can my Claude integration show something interactive in the chat instead of plain text? Do I have to build that to publish?**

It can, and you don't have to. The piece you want is an MCP App, which lets your connector's MCP server display interactive UI components inside the conversation. The connector is the part of a Claude plugin that points at the MCP server you build and host, and MCP Apps is how that server gets its interface. Adding interactive UI is an optional step in building a plugin, coming after the MCP server and before testing. Skip it if you don't want components in the conversation; the plugin is still complete without one.